Enterprise Frontier Safeguards (EFS) for customer traffic lists support on five platforms, and its status is beta on every one. They are the Claude API, Claude Models on Google Cloud (Anthropic managed), Claude Models on Google Cloud (Google managed), Amazon Bedrock (bedrock-runtime) and Claude Platform on AWS. The feature lets a company's eligible customers use supported Claude models with their safety data in a bucket held by the company or the customer. For all five platforms, the only API listed is the Messages API.